A type mismatch in TrueNAS's open-source middleware was silently wiping the encryption key cache on every sync. The bug already existed in adjacent code when a pull request refactoring ZFS encryption came up for review, and Anthropic said a human reviewer scanning the changeset wouldn't immediately go looking for that kind of issue. According to Anthropic, it was brought to light during early access by Code Review, a feature of Claude Code.